Getting a replacement answer for every stream that a safety classifier stops isn't something an app on Claude Haiku 5.5 can count on. The app still needs its own handling for a Messages API stream that ends with `stop_reason` `"refusal"`: swap the partial text for a message and drop the declined turn from the history. The gap comes from the two retry options. Having the API retry on another model, called server-side fallback, isn't offered for Claude Haiku 5.5. Having the SDK do so, called client-side fallback, picks up some streamed refusals and leaves others.